**The event types for Bedrock sessions include `user.define_outcome`, so I assumed outcomes work there. Why does my request return a 400?**

Amazon Bedrock does not support Managed Agents outcomes. The beta Claude API for Managed Agents on Amazon Bedrock does list a `user.define_outcome` event type, which holds the server-generated `outcome_id` that `span.outcome_evaluation_*` events reference. Even so, a request that sends this event on Bedrock fails with a 400 error.

You can confirm the cause from the error itself. When the error has details, `error.details.error_code` is `feature_unsupported_on_platform`. Details are not always present, so check that `error.details` exists before reading the code. Leave `user.define_outcome` out of the events that you send to a Bedrock session.